Documented exceptions to the "usually never" rule on multi-model topologies (teams of models sharing a task) number three in an eval-driven cost-reduction search for a Claude app. First, the executor, the model that carries out the work, is constrained to be cheap or non-Claude. Second, the executor is genuinely weak. Third, the task has a visible, checkable artifact. Each one justifies a task-shape preflight. In other cases the expected answer is a single strong model at the right effort.